**What is Claude Opus 4.8 especially good at, and will my Opus 4.7 prompts need a rewrite?**

A rewrite shouldn't be necessary. Claude Opus 4.8 performs well on prompts written for Claude Opus 4.7 without any changes, so you can begin with what you already have. Its particular strengths are in four areas: long-horizon agentic work, knowledge work, vision, and memory tasks.

The behaviors that most often call for tuning on Claude Opus 4.8 include response length, effort and thinking depth, and how readily the model calls tools. Run your existing prompts first, then adjust those areas if the results don't match what your product needs.